**I like to see changes before they hit my files. My understanding is that the Claude Cookbooks `add-registry` command asks before writing anything. Is that how it's set up?**

That understanding is correct. The `add-registry` command in anthropics/claude-cookbooks instructs Claude to put its proposals in front of you before editing. If the notebook's author is new, Claude shows the proposed `authors.yaml` entry for review and adds it after approval. It then shows the proposed `registry.yaml` entry, and only after you approve that one does it use the Edit tool to append the entry to `registry.yaml`. A new author therefore means two reviews, while an author already in `authors.yaml` means one.